**The SWA discovery URL loads fine from my office laptop. Does that prove Anthropic can get our public keys?**

A request from inside your network doesn't prove it. For Workload Identity Federation with Idira Secure Workload Access (SWA), test from outside your network and send no credentials. Request the trust domain's `oidc_discovery_url`, which serves the OpenID Connect discovery document, using your own tenant and trust domain names:

```bash
curl -sS "https://acme.secretsmgr.cyberark.cloud/api/swa/trust-domains/prod.example.com/.well-known/openid-configuration"
```

Two checks follow. The `issuer` field must be an exact match for the issuer URL that you register on Claude Platform. Next, fetch the URL given in `jwks_uri` and confirm that `keys` has entries. If both requests succeed and both checks pass, you have confirmed that Anthropic can fetch the keys.